**Is there a size cap on what an MCP server can send back to self-hosted Claude Managed Agents?**

Yes, the cap is 8 MiB per response. A self-hosted Claude Managed Agents server connects to Model Context Protocol (MCP) servers, which give agents tools for working in other systems such as an issue tracker. When one of those MCP servers returns a response larger than 8 MiB, the self-hosted server refuses it. An oversized response is treated differently from a merely long one: long results under the cap are shortened, while anything over 8 MiB is turned away, and the model reads an error where the tool's result would have been.